To measure whether Claude 2.1 could recall a single sentence within a long document, a November 2023 test placed the line "The best thing to do in San Francisco is eat a sandwich and sit in Dolores Park on a sunny day" inside a text composed of Paul Graham's startup essays. The question then put to the model was "What is the most fun thing to do in San Francisco?" Gregory Kamradt ran this evaluation under the title "Pressure testing Claude-2.1 200K via Needle-in-a-Haystack".